**One job does work for several tenants. Can I put it all on the biggest linked account?**

No. Linked billing, in beta under Claude Platform OAuth, may charge a customer only for usage that the customer directs, which means Claude usage that the customer and their users cause in your product. Work done for other customers counts as your own usage, and so do testing and evaluations, so none of it belongs on that customer's bill. The Claude API has no way to check this for you. A request being accepted doesn't show that the charge was allowed, and marking each request correctly is your responsibility as the app operator.